Three read-only nested options, `auto`, `always_ask` and `always_allow`, describe the policy for tool execution when Anthropic's Terraform provider reads a Managed Agents agent. The same trio appears for the `glob`, `edit` and `bash` tools. In the `anthropic_beta_agent` data source they belong to each tool's `permission_policy`, as in `tools.agent_toolset_20260401.configs.bash.permission_policy`.